**Q: Effective settings endpoint or Activity Feed? I need to know both what a setting is and who last changed it, and I can't tell which part of the Compliance API to use.**

You need both, one for each question. The effective organization settings endpoint (`GET /v1/compliance/organizations/{org_uuid}/settings`) gives the current resolved state. Its response reflects the moment you read it, and nothing is snapshotted, so it carries no earlier values.

The Activity Feed covers the audit side: who changed what, and when. Changes to most of these settings surface there as events. Note the word "most", since not every setting is guaranteed a feed event. A typical flow reads the endpoint to see what is in force now, then queries the feed to trace a value that looks unexpected.